**mt- in mouse, MT- in human**

Mitochondrial gene names begin with lowercase mt- in mouse and with uppercase MT- in human. Because the prefix differs from one species to another, the gene annotations of a single-cell RNA-seq dataset should be checked during quality control, where mitochondrial content is one of the calculated metrics. "Check gene annotations" is the name of this best practice in single-cell-rna-qc, a skill from the bio-research plugin that Anthropic keeps in its knowledge-work-plugins GitHub repository.